The Claude for Government Web import can be run only by the user who owns the conversations, and it requires that user to sign in with their work account first. Administrators cannot export those conversations on anyone's behalf. For that reason, an agency moving from the retired web app to Claude Desktop should have people run the import before they leave the agency.